**Black Duck Security Scanner plugin: questions and answers**

*Where does it run?*
The Claude marketplace listing for Black Duck Security Scanner says that Black Duck MCP brings the AI-powered security analysis of Black Duck Signal "directly into Claude Desktop." MCP, the Model Context Protocol, is a standard that connects AI applications to external tools and data.

*What can it examine?*
A scan can target git changes, individual files or full projects. In each case the plugin checks the code for security vulnerabilities.

*Is the code processed on the user's own computer?*
The listing places the processing with Black Duck. Source content that is scanned gets transmitted to Black Duck's remote analysis endpoint, where it is processed. Claude Desktop is where the analysis is made available to the user.

*How many tools does the plugin provide, and what are they called?*
There are two. One is `run_changes_security_scan` and the other is `run_security_scan`.

*In what form do the findings arrive?*
Scan results are exposed as MCP resources. A resource is data that is made available to an AI application through MCP, while a tool is an operation that can be called. The listing says that the results are exposed this way for detailed AI-driven analysis.

*What does a scan involve from end to end?*
Code is chosen at one of the three scopes, the scanned source content goes to Black Duck's remote endpoint for processing, and the results are exposed as MCP resources for analysis.